Midway through a chat, Hana's email assistant notices an overdue invoice and should offer the user a ready-made button. Hana, a full-stack contractor, has been trying to pick such suggestions out of the reply text in the browser, with fragile results.

The Claude Agent SDK email-agent demo has a dedicated message for this in its Actions Specification (v2). An action instance is a template that the agent has filled in with precise parameters during the conversation. The server delivers those instances to the client over WebSocket, shown here in TypeScript notation:

```typescript
{
  type: "action_instances",
  actions: ActionInstance[],
  sessionId: string
}
```

The array field is named `actions`, and `sessionId` identifies the session. Hana should not confuse this message with `action_templates`, which lists the available templates and is sent on connection.